**`prompts/get` (`GetPromptRequest`) in MCP 2026-07-28**

`prompts/get` is the method that a client calls to get a prompt provided by a server in version 2026-07-28 of the Model Context Protocol (MCP) specification. Its schema type is `GetPromptRequest`, a JSON-RPC request that expects a response. All four fields are required: `jsonrpc` is fixed to `"2.0"`, `id` is a `RequestId`, `method` is the literal `"prompts/get"`, and `params` is a `GetPromptRequestParams` object.

```ts
interface GetPromptRequest {
  jsonrpc: "2.0";
  id: RequestId;
  method: "prompts/get";
  params: GetPromptRequestParams;
}
```